Priyanka is registering a new Zoom app for her telecom team and has reached the step where she picks which permissions it will ask for. She wonders whether one broad permission will cover everything the app does with phone numbers.

The Number Management reference in the Zoom plugin of Anthropic's `anthropics/knowledge-work-plugins` repository warns against assuming so. It notes that OAuth scope names, the permissions an app requests, are defined per operation and are frequently granular. Its tables list methods, paths and operation IDs, not scopes.

The reference says to check the Zoom API Hub operation page for the exact scopes before implementation. Priyanka should look up each operation she plans to call, such as `listPhoneNumbers` and `DeleteNumbers`, separately. The plugin's `/setup-zoom-oauth` workflow also covers choosing the auth model, scopes and redirect flow for a Zoom app.